**Pre-launch checklist: reselling Claude with user profiles**

Work through these items before opening a Claude-based service to outside customers. A user profile is a Claude Platform record that lets Anthropic tell one end customer's requests apart from everyone else's under your organization.

- [ ] **Confirm that the feature is aimed at you.** User profiles are for organizations that offer Claude in a product or service to people outside their company. Gateways, routers, and resellers count. Requests for your own usage need no profile.
- [ ] **Find the customers for whom profiles are required.** Two groups qualify: end customers who get zero data retention (ZDR) from you on certain models, and end customers who use an Anthropic program, such as the Cyber Verification Program, through your platform.
- [ ] **Check the remaining customers.** For them, profiles are required if Anthropic has told you that your platform must use them.
- [ ] **Get ZDR terms where they apply.** On certain models, you need terms before offering end customers ZDR in promptable offerings. Your account team can tell you whether the models you offer are affected and by what date profiles must be set up. Offering any model with standard data retention needs no ZDR terms.
- [ ] **Classify offerings first.** If end customers get Enterprise Frontier Safeguards from you, or ZDR on certain models, classify each offering before creating profiles. The classification determines how many profiles you need.
- [ ] **Escalate unclear cases.** Where end users (people outside your company who use the service) cannot direct or prompt the model, ask your account team before creating any profile. Also ask if Anthropic hasn't said that you need profiles or part of your product is uncertain. Without an account team, ask Anthropic support.